A work order that shows up on two different shifts is not a duplicate in the claude-for-manufacturing plugin's consolidated dataset. Duplication occurs only when two rows share the work order, the shift and the production day, and the contract classifies that as a duplicate key under mismatch class 8. The distinction follows from how good and scrap quantities are recorded: a single row for each work order, shift and production day, kept on the `production_output` tab.